A freelance consultant named Tomás works for three clients, and each has given him a Claude API key. While tidying his laptop he finds an environment file with a key and no label. His usual workaround is to email each client and ask whether the key looks familiar, which takes days.

One request answers the question. The Get Current Organization endpoint of the Claude API, which appears in the beta section of the API reference, returns information about the organization that the calling key belongs to. Tomás loads the unlabeled key into `ANTHROPIC_API_KEY` and calls `GET https://api.anthropic.com/v1/organizations/me` with it:

```bash
curl https://api.anthropic.com/v1/organizations/me \
    -H 'anthropic-version: 2026-10-21' \
    -H "Authorization: Bearer $ANTHROPIC_API_KEY"
```

The request has to be authenticated with the key he is curious about, because the answer describes the organization associated with whichever key made the call.